**Converting lab instrument files to a standard format**

Laboratory instruments export results as PDF, CSV, Excel or TXT files. Turning any of those four file types into Allotrope Simple Model (ASM) JSON, or into a flattened 2D CSV, is the job of a skill that Anthropic publishes on GitHub. It can also work out the instrument type automatically. The skill is named `instrument-data-to-allotrope`, and it belongs to the bio-research plugin in the anthropics/knowledge-work-plugins repository.